Dana runs the platform team at a logistics company and has two items on her PHP backlog. One engineer wants to add extra request-handling steps through the options passed with a request, and another wants to check how trace delivery to the team's telemetry endpoint is going.

Anthropic PHP SDK version 1.20.0, released on 2026-12-10, covered both. It added `withMiddleware()` to the client's `RequestOptions`, and it added `delivery_health.traces` to telemetry destinations, which were in beta in that version.

The second engineer should also know about version 1.22.0 (2026-12-16), which added telemetry destinations outside beta and removed deprecated fields from the beta resource. From that version, code reads `last_error`, `last_error_at` and `last_success_at` under `delivery_health.traces` instead of directly under `delivery_health`.